**How to have Claude read a file attached to a Gmail message**

Claude can download a file attached to one of your emails, such as a PDF or an Office file, and then read it or work with it. It reaches the file through the Gmail connector, the connection between Claude and your Gmail. The feature works on the Pro, Max, Ultra, Team, and Enterprise plans.

1. Confirm that your plan is Pro, Max, Ultra, Team, or Enterprise. On Team and Enterprise, an Owner or Primary Owner has to enable the connector before you go further.
2. Open the Connectors page in Claude and connect Gmail.
3. If you are working in chat, check that code execution and file creation are on. Chat needs them for attachments.
4. Ask Claude about the attachment.

Suppose a landlord emailed you a lease as a PDF. With Gmail connected and code execution and file creation switched on in chat, you could write, "Summarize the lease PDF attached to my landlord's email." Claude downloads the file through the Gmail connector and gives you a summary. Anthropic's changelog entry for the feature illustrates this kind of case with a chat that shows a Gmail attachment download tool row followed by a summary of a lease PDF.

Following these steps does not guarantee access. Opening attachments isn't available in every organization, and it also isn't available when an organization sets reading email to need approval or blocks reading email.